**How did Grab go about picking a model for its merchant assistant? I'm curious whether it was purely technical testing.**

Technical testing was only part of it. Anthropic's case study says Grab evaluated multiple AI models on both technical capabilities and real-world business impact. The team tracked how models performed on merchant engagement and retention, and it interviewed merchant partners to learn about their experiences. Grab Product Manager Chris Collard reported the outcome: "We ran evaluations focused on our GrabMerchant AI Assistant use case, and Claude models demonstrated the best performance for our requirements." His claim is specific to Grab's own requirements and to that use case.